**Memory store `updated_at`**

`updated_at` records, in RFC 3339, when a Claude API memory store was last changed. It belongs to the beta `BetaManagedAgentsMemoryStore` object, which represents a named container for agent memories. The timestamp moves when the store's `name`, `description` or `metadata` is changed, and archiving the store moves it as well. Changes to the memories inside the store leave it as it was.